**My understanding is that running the Agent Proxy in our own network keeps the session's contents on our side. Correct?**

That isn't how it works. What Claude reads and writes in a Claude Code session reaches Anthropic, such as in the session's transcript, whether or not you use the self-hosted Agent Proxy. Adding the proxy doesn't change that.

It helps to separate two paths. The proxy's checks, which describe each request before it's forwarded, don't include request or response bodies today. But if Claude reads a service's response during the session, that content can still reach Anthropic through the transcript. The same goes for what Claude writes, such as the command that made a request.